"Not in a project" is how Claude Enterprise spend reporting shows Claude Code or Cowork usage from a user's own computer when that user can't open the project it was aimed at. Grouped by a tag, the same usage shows as "No tag." Such usage only counts toward a project the user can open. If a shared settings file names a private project, either share the project with everyone who uses the file, which lets them see its contents, or use a separate project just for tracking spend.